# Questions admins ask about Claude Tag gateways

**When is a gateway the right choice?**
It fits when Claude Tag should call your internal services and you don't want a long-lived credential for those services stored in Claude. You run the gateway between Claude and your systems, and Claude presents a short-lived signed identity token in place of a stored credential.

**What does the token tell the gateway?**
It names your organization and the agent making the request. An agent is Claude's identity in one Slack channel. From that, the gateway decides what the agent may do and forwards the request using credentials you hold.

**Where is a gateway connected?**
Open admin settings, find **Claude Tag** in the sidebar, and go to **Federated agent access** (claude.ai/admin-settings/claude-tag/federated-cloud-access). The **Gateways** section on that page is the place.

**Can any admin do it?**
No. The task is limited to an organization Owner or an admin who has full Claude Tag management permission.

**How many gateways can one organization have?**
The cap is 5 registered addresses, and it covers gateways and authorization-server audience addresses combined. An organization with two authorization-server audience addresses has room for three gateways.

**Does the console verify tokens for me?**
It does not. Your gateway performs the subject check on every token, confirming that the token belongs to your organization. The console's part is the connection check, which runs once as you connect the gateway and confirms that the gateway really does the subject check.